Scattered try/except blocks in a stock-photo captioning service treat every failure alike, so malformed requests get re-sent and throttled ones never slow down. One Python SDK helper can sort failures for fast mode (`speed="fast"`) on Claude Opus 5.5. A rate limit error drops `speed` and retries at standard speed, or re-raises if the request was not fast. Connection errors and statuses of 500 or above are re-sent, bounded by `max_attempts=3`. Status errors below 500 re-raise. The drop to standard speed misses the prompt cache.

```python
client = anthropic.Anthropic()

def send(max_attempts=3, **params):
    try:
        return client.with_options(max_retries=0).messages.create(**params)
    except anthropic.RateLimitError:
        if params.get("speed") == "fast":
            del params["speed"]
            return send(**params)
        raise
    except (anthropic.APIStatusError, anthropic.APIConnectionError) as error:
        if isinstance(error, anthropic.APIStatusError) and error.status_code < 500:
            raise
        if max_attempts > 1:
            return send(max_attempts=max_attempts - 1, **params)
        raise

message = send(
    model="claude-opus-5-5",
    max_tokens=1024,
    speed="fast",
    messages=[{"role": "user", "content": "Caption: dog on a pier at dusk"}],
)
```